**Comparing the three parts of a WebMCP Evaluator build plan**

The WebMCP Evaluator plugin in the Claude marketplace divides its build plan for a web page into registered tools, recommended tools and a do-not-expose list. Each part answers a different question about what AI agents should be offered on that page.

*Registered tools: what is already there?* This part looks at the present state of the page. It lists the WebMCP tools that the page already registers and gives every one of them a mark: keep it, rename it, or fix its description.

*Recommended tools: what should be added?* Here the plan turns to tools that the page does not yet have. No recommendation stands alone, since each proposed tool is tied to something on the page, namely a link, a form, or a registered tool.

*Do-not-expose list: what must be withheld?* The last part names actions that agents must not be given. The plugin's listing offers payment, ordering, and anything irreversible as examples of such actions.

Set side by side, the parts differ in what they list and what they ask for. The first two list tools, existing in one case and proposed in the other, while the third lists actions. The registered part asks for a verdict to be applied to each existing tool, the recommended part asks for additions, and the do-not-expose part asks that certain actions stay out of agents' hands. The first two parts can also connect, because a recommended tool may be tied to a tool that is already registered.